To put headings over Claude's live output, the author of a car-repair diagnostic script searches the incoming words for phrases like "in conclusion" and guesses that the answer starts there. The guess often misses.

A Claude API stream announces these boundaries itself. In the TypeScript SDK, a `content_block_start` event marks the beginning of a block, one section of the response. Its `event.content_block.type` reads `"thinking"` for reasoning or `"text"` for the reply, so the heading can be printed before the section's content.

```typescript
for await (const event of stream) {
  if (event.type === "content_block_start") {
    switch (event.content_block.type) {
      case "thinking":
        console.log("\n[Thinking...]");
        break;
      case "text":
        console.log("\n[Response:]");
        break;
    }
  }
}
```

Here `stream` is the result of `client.messages.stream(...)`. On Claude Opus 5.6, thinking blocks have empty text unless the request sets `thinking: { type: "adaptive", display: "summarized" }`.